**Somebody told me Claude Managed Agents is Opus-only. Are Sonnet and Haiku really out?**

They're in. Claude Managed Agents (beta) environments support four Sonnet models and two Haiku models:

- **Sonnet:** `claude-sonnet-5-6`, `claude-sonnet-5-5`, `claude-sonnet-5`, `claude-sonnet-4-6`
- **Haiku:** `claude-haiku-5-5`, `claude-haiku-4-5-20251001`

Copy the IDs exactly, since `claude-haiku-4-5-20251001` carries a date suffix and the other five do not. You choose the model on the agent, alongside its prompt and tools, and that agent definition is the same whether tools run in a cloud environment that Anthropic manages or in a self-hosted sandbox on your own infrastructure.